**A confirmation granted without you**

A call that was supposed to wait for your confirmation can be confirmed by the very script that made it. The cause is credential access: whatever a script's calls are able to use, the script can act with. To prevent this in Claude Managed Agents (beta) sessions with async tools, where tool calls come from scripts, never hand the agent a Claude API access token or a Developer API key.